A team that wants Claude helping with on-call in its channel or repo needs several things prepared: a list of connected tools, draft triage playbooks drawn from its own past incidents, policy answers from a human, a check against incidents held out from the drafting, and scheduled routines. Anthropic's oncall-kit repository (anthropics/oncall-kit) covers these steps with one set of markdown instructions for Claude, the `oncall-setup` skill. Anthropic labels the kit a reference implementation, unmaintained and closed to contributions.